**Worked example: one customer complaint through a stack of Claude Cowork plugins**

Product managers at Anthropic layer four plugins in Claude Cowork, a practice called plugin stacking. As described in Anthropic's guide "How teams at Anthropic use Claude Cowork," the productivity plugin supplies personal context and calendar, the data plugin supplies live analytics, the sales plugin supplies customer insights from calls and tickets, and the product plugin supplies roadmap methodology and the structure for a PRD (product requirements document).

The guide illustrates the stack with a single customer complaint, which can be traced across three of those plugins.

1. **Origin.** The complaint comes from the sales plugin, the layer that carries what customers have said in calls and tickets.
2. **Grounding.** Usage data from the data plugin gives the complaint a basis in how the product is actually used.
3. **Priority.** The complaint shapes the priority call made in the product plugin, with that usage data behind it.

Anthropic presents this as a compounding effect. Any one plugin is useful alone, but the guide says that together they are "more than the sum," since context held by one plugin informs the others.

The same stack changes how PRDs are produced. Claude retrieves the usage figures, brings forward the customer feedback that is relevant, and writes a draft that follows the structure the team uses for its PRDs. According to Anthropic, the resulting documents rest on real data and customer context, not on generic templates.